`read:plugins` has to accompany `write:plugins` whenever an Enterprise Admin API key both inspects and modifies plugins in Claude Enterprise. The reason is a rule that spans the key's scopes: write and delete scopes leave read endpoints uncovered, so the read scope is selected separately. `write:ip_allowlist` is the sole exception, because it reads the organization's IP allowlist as well as replacing it. The IP allowlist endpoints are in beta.